**Someone on my team claims thinking budgets are gone from Sonnet 4.6, same as on the newer models. Our Go service still sends one. Who's right?**

Your teammate is one step ahead. On Sonnet 4.6 and Opus 4.6, the Anthropic Go SDK's `ThinkingConfigParamOfEnabled(budgetTokens)` is deprecated, not removed. Removal, with a 400 if the budget is sent, applies to Opus 4.7+, Sonnet 5+ and Fable / Mythos 5/5.1/5.2.

The mode to use on both 4.6 models is adaptive thinking, which lets Claude determine when and how much to think instead of following a fixed token count. Build it like this and pass it as `Thinking` in `MessageNewParams`:

```go
adaptive := anthropic.ThinkingConfigAdaptiveParam{}
thinking := anthropic.ThinkingConfigParamUnion{OfAdaptive: &adaptive}
```